**One missing colon in a Ruby Managed Agents condition**

A check such as `event.type == "agent.message"` reads correctly but compares against the wrong kind of value, so it will not match events streamed from a Claude Managed Agents (beta) session. Adding a colon fixes it, because the Ruby SDK represents received event types as Symbols. Look for the same slip wherever approval status or idle reasons are tested, since `:ask` and `:requires_action` are Symbols too.

```ruby
puts "reply" if event.type == :"agent.message"   # Symbol, not "agent.message"
# on a tool-use event:  event.evaluated_permission == :ask
# on an idle event:     event.stop_reason.type == :requires_action
```